**Q: I'm new to Claude Tag. How can I tell whether a channel's model was set on the channel or came from higher up?**

Check `sources` (`Sources` in the C# and Go SDKs). Every channel or workspace object in the beta Claude Tag API, available to Claude Enterprise organizations, includes it, and it names the level behind each setting's value. What you see depends on the read. A stored-values read, the default, names the channel or workspace itself for a setting that it stores and gives `null` otherwise. A read of what applies (`include_inherited=true`) names whichever level sets the value, or gives `{"type": "default"}` when no level does. You need the second kind. This holds for every setting except `instructions`, whose source is a list.